**How-to: collect the `anthropic` 1.x upgrade checks into one short script (Python)**

A branch that upgrades the `anthropic` Python SDK from 0.x to 1.x often gets several rounds of fixes, so it helps to keep the checks in a file that can be rerun. This version assumes that the migrated code lives in `src/` and that the project has `mypy` configured.

```bash
python -c "import anthropic, httpx2; print(anthropic.__version__)"
python -m compileall -q src/
mypy src/
```

**Line one** applies only once 1.x is installed in the environment. It imports the SDK along with `httpx2`, the maintained fork of `httpx` that 1.x uses as its HTTP layer, and prints the SDK version. Leave it out where 1.x is not installed yet.

**Line two** is the mandatory check: `compileall` has to pass over the whole scope that was edited.

**Line three** runs whichever type checker the project has configured, so substitute `pyright` if that is the one in use, and drop the line if there is none. It earns its place because nearly every call site missed during the manual edits is a type error on 1.x. Append the test suite as well, provided that it runs without credentials.

One check needs a person to read the results. Repeat the searches for 0.x patterns that produced the original inventory, and account for every match still present. Acceptable reasons include `httpx` used for something unrelated to the SDK, a `Raw*` name, or `output_format=Model` passed to a helper such as `parse` or `stream`. Record each reason in the upgrade report, and fix any match that has none.